**The `state` body parameter (`ComplianceSettingsStateParam`)**

`state`, of type `ComplianceSettingsStateParam`, is the body parameter that gives the desired state to the Claude API endpoint Update Compliance Settings (`POST /v1/organizations/compliance_settings`). Its object form is `{"type": "enabled"}` or `{"type": "disabled"}`. The string shorthand `"enabled"` or `"disabled"` is accepted in place of the object. The response always returns the canonical object form, even when the request used the shorthand.

```json
{"state": {"type": "enabled"}}
```

```json
{"state": "enabled"}
```